Threat categories evolve, so teams automating security alerts benefit from being able to add agent types and to develop and deploy agents independently, while events move from one stage to the next. Anthropic sketches such a system in its April 2026 post on multi-agent coordination: triage sorts alerts by severity and type, network investigation and identity analysis agents take the alerts routed to them, a context-gathering agent answers their enrichment requests, and findings reach a response coordination agent that decides what to do. This security operations example illustrates the publish/subscribe design called the message bus.